**Matter-workspace skill: no output routing, no cross-matter judgment**

The matter-workspace skill of the ip-legal plugin, in Anthropic's claude-for-legal repository, does not auto-route outputs. It tells a substantive skill, one doing the actual IP work, which matter folder is active; that skill decides where to write and what to put there. Nor does matter-workspace decide whether cross-matter access is appropriate. It reads the `Cross-matter context:` flag in the practice-level CLAUDE.md and obeys it.